**Q: How does Common Room's call-prep skill find out what my own company sells? Do I have to explain it every time?**

Usually you don't. The call-prep skill in the Common Room plugin calls this "company context": what the user's company sells and who it sells to, its ICP (ideal customer profile). The skill loads that context only when a step uses fit, ICP or positioning, and skips it for plain lookups. The first place it looks is `Me.company`, which gives the company's name, domains and a summary. When that is empty, it looks the company up as an Organization and then searches the web. Only if neither of those helps does the skill have Claude ask you, and it asks once per session.